Domain claiming is a Claude Enterprise setting that brings the personal accounts on a company's email domain into the company's organization. It works in one direction only: once it is turned on, it cannot be reversed. That makes it one of the four hard-to-undo settings in a rollout, alongside organization topology, group structure, and data retention, and an Owner should give it extra care.